Two puzzles landed on Greta's IT help desk in one morning. A developer's remote tool server refused Claude Code's connection with no clear reason, and another developer's company-provided plugin catalog never seemed to refresh.

Claude Code 2.1.329 (November 19, 2026) added a row for each problem. For the first, the developer runs `/mcp` and opens the server's page. The "Server message" row there shows the JSON-RPC error message of a remote HTTP MCP (Model Context Protocol) server that refuses the connection, so Greta gets the server's own explanation.

For the second, the developer runs `/status`. Its "Marketplace auto-update" row names the managed marketplaces that get no automatic updates and says why. Greta now asks for the text of the matching row in every such ticket, along with the output of `claude --version` to confirm 2.1.329 or later.